**I'm new to OAuth in MCP. The redirect came back with a code, but there's no `iss` in it. Is that fatal?**

It depends on one field in the authorization server's metadata: `authorization_response_iss_parameter_supported`, which a server uses to advertise that it includes `iss` (the issuer identifier) in authorization responses. The MCP authorization specification, version 2026-07-28, gives two outcomes for a missing `iss`:

- The field is `true`: the MCP client rejects the response, since the server advertised the parameter and it is not there.
- The field is `false` or absent: the MCP client proceeds.

Make this decision before sending the authorization code to any token endpoint.